**New here. How do I tell a Claude Managed Agents session what result I'm after from the very start, instead of adding it later?**

Include a `user.define_outcome` event in `initial_events`, the optional array of events that a session receives at creation in Claude Managed Agents (beta). It is one of only two types allowed there; the other is `user.message`.

Two rules are enforced with status 400. The list may contain no more than one `user.define_outcome` event, and that event must have a `rubric`. Break either rule and the create request is rejected, which means no session is created. Beyond that, the event is accepted under the same conditions that apply when you send it to an existing session, so defining the outcome early doesn't relax any requirement.